**Porting a Managed Agents client from Ruby to Go: my nil check on the processed timestamp has no equivalent.**

*In Ruby I test `processed_at` for `nil` to spot queued events.*

Go changes both the name and the empty value: the field is `ProcessedAt`, and an event that is still queued holds `time.Time{}`. Every event in a Claude Managed Agents (beta) session's history has this timestamp, which is set when the event finishes processing.

The name is `processed_at` by default, `processedAt` in Java and PHP, and `ProcessedAt` in C# and Go. The unset value is `null` in general, with four language-specific forms: `None` in Python and Rust, `nil` in Ruby, `Optional.empty()` in Java, and `time.Time{}` in Go.